**Turn on both switches**

**Turn on both switches** is the last step of allowing browser sign-in in place of the broker, which an Enterprise Admin Console admin can do so that Claude Code signs developers in when the sign-in flow is `broker`. The admin completes the earlier steps while preparing the connection, but holds this one back until turning on sign-in from Claude Code. If sign-in from Claude Code is already on, the admin tells developers first and takes the step afterward.